Elif, a bootcamp graduate, is wiring up a code review page. Her saved remarks are keyed only by a line identifier, and she cannot see how the final text would learn the file name, line number or code for each remark.

The playground skill's diff review template, part of the playground plugin in the GitHub repository anthropics/claude-plugins-official, stores that metadata on each diff line element for prompt generation. It uses four data attributes: `data-line-id`, `data-file`, `data-line-num` and `data-content`.

```html
<div class="diff-line addition"
     data-line-id="0-1-5"
     data-file="src/utils/handler.py"
     data-line-num="45"
     data-content="subagent_id = tracker.register()">
```

When the template builds the prompt, it finds the element by its `data-line-id` and reads the other three values:

```javascript
const lineEl = document.querySelector(`[data-line-id="${lineId}"]`);
const file = lineEl.dataset.file;
const lineNum = lineEl.dataset.lineNum;
const content = lineEl.dataset.content;
```

Elif needs to set all four attributes when she renders each line.